The deploy script for a language-tutoring app keeps its Claude agent's definition in version control. On each release it fetches the live agent, compares the whole object with the file, and pushes an update if they differ. They differ every time, even when nobody changed anything.

This follows from how Claude Managed Agents returns an agent: a read can hold fields and defaults that you never sent. A full comparison against your own definition can therefore report differences that are not real changes. To tell whether an agent needs an update, compare only the fields that you set and ignore the rest of the read.

When a real difference does call for an update, note that updates replace `tools`. Send each custom tool, meaning a tool your application executes, with its `permission_policy`, or the policy silently resets to `always_allow`.